# Troubleshooting: Claude Code Ignores Configuration from Another Folder

**Skills, commands, and subagents from an `--add-dir` folder are all missing.** Look for a `--setting-sources` flag on the CLI, or `settingSources` in the Agent SDK, that excludes `project`. All three types load through that setting source.

**Only the commands and subagents are missing.** The session may be in bare mode, which skips those two types from flag-added directories.

**An edit to a skill took effect, but an edit to a subagent did not.** From an `--add-dir` directory, `.claude/skills/` has live reload. `.claude/commands/` and `.claude/agents/` load without it.

**The wrong version of a command runs.** When your project and the added directory define the same command name, the project's command wins.

**You need the skills from a subfolder of your project mid-session.** Run `/add-dir` with the path of that subdirectory of your primary working directory:

```
/add-dir packages/billing
```

Its skills, commands, and subagents stay loaded for the rest of the session, and no working directory is added. This needs Claude Code v2.1.257 or later.

**Hooks from a parent folder don't run, though its output styles appear.** The two follow different search rules. Output styles are found in the current working directory and its parents, in `~/.claude/`, and in managed settings. Hooks and other `.claude/settings.json` keys come from the current working directory's `.claude/` folder with no fallback to parents, together with `~/.claude/settings.json` and managed settings.